The business-pulse skill in Anthropic's Small Business plugin gives a fix for duplicate rows in the QuickBooks sales-by-customer summary, where a customer with sub-customers or jobs gets both a parent summary row and a total row with the identical figure. Before ranking or summing, Claude drops the rows whose metadata type marks them as a total and keeps the parent summary row. The skill calls the duplication "a guaranteed error on any book that uses jobs or sub-customers, which in the trades is most of them."